**Q: How long does it take insurers to build in a new regulation, and has Claude changed that for DXC?**

Across the insurance industry, embedding a new regulatory rule has historically taken 12 to 18 months, according to Anthropic's customer story about DXC Technology. In DXC's use, Claude ingests complex legislation in seconds to minutes. Bill Pieroni, DXC's Global AI, Strategy & Growth Executive, summed up the change as "stuff that took months now is days." The two time scales refer to different steps: seconds to minutes describes Claude taking in the legislation, while days describes how long DXC now takes to embed new regulatory rules.